Structured outputs on the Claude API, which constrains a reply to a JSON schema sent in `output_config.format`, has a slower first request for each new schema. On that request the API has to turn the schema into rules that limit what the model can write. The rules then stay cached for 24 hours after their last use. A schema that changes, or one that is rarely used, pays the first-request wait again, so keep the schema stable when latency matters.